# Checklist: before you delete a doc in Claude Docs

Deleting a doc in Claude Docs is permanent. No trash holds it afterward, and everyone you shared it with loses access once it's gone. Go through these points first.

**1. Save a copy if you may want the content later.** Click "Export" and choose a format:

- Word (.docx)
- PDF (.pdf)
- Markdown (.md)
- Google Docs
- HTML, listed under "More formats"
- Plain text, also under "More formats"

If the material should continue as a deck, ask Claude to turn the doc into a presentation with Claude Slides.

**2. Consider who else is using it.** Docs begin private to their creator, so a doc you never shared affects only you. Sharing is done the same way as for any artifact, by opening the doc and clicking "Share." Sharing settings can't be changed in the Claude app for iOS and Android.

**3. Give collaborators time to export their own copies.** Most docs can be exported by the people they're shared with, whatever their access level (Viewer, Commenter, or Editor), and that includes invitees from outside your organization. Tell Viewers, Commenters, and outside invitees to expect a prompt, since they're asked to confirm every export.

**4. Confirm that you own the doc.** The owner is the person who created it, and only the owner can delete it.